**`cascaded_from_agent_id` on `ccr_agent_deleted`**

`cascaded_from_agent_id` is an optional field on the `ccr_agent_deleted` activity, which Anthropic's Compliance API returns from `GET /v1/compliance/activities` when a Claude Code agent is deleted. When set, it names the Slack workspace's dedicated agent whose deletion attempt caused this agent to be deleted too. A direct deletion leaves it unset. The field does not prove that the parent agent is gone, since the parent's own deletion may have failed after the cascade committed. To confirm, look for a separate event whose `agent_id` equals the `cascaded_from_agent_id` value.